A person's typed question and a batch of tool outputs both occupy the user's side of a Claude API conversation. The Anthropic Go SDK represents each as content blocks: a question becomes a block through `anthropic.NewTextBlock`, and tool outputs are collected in a `[]anthropic.ContentBlockParamUnion`. One constructor turns either form into a user turn, and it is `anthropic.NewUserMessage`.

```go
question := anthropic.NewUserMessage(anthropic.NewTextBlock("How tall is Mont Blanc?"))

toolResults := []anthropic.ContentBlockParamUnion{}
// ... append tool result blocks ...
results := anthropic.NewUserMessage(toolResults...)
```